An infrastructure engineer at a logistics firm must let Claude reach two things from Slack: a proxy that his team wrote and an AWS account. He wonders whether he has to write verification code for both.

Claude Tag's Federated agent access delivers its signed identity token, a JSON Web Token, in two different ways. A gateway that the organization runs receives the token in a request header and verifies it directly:

```text
Authorization: Bearer <identity token>
```

AWS, Google Cloud, or the organization's own authorization server instead receives the token in a token exchange and returns one of its own credentials. The engineer's proxy, connected through **Connect a gateway**, therefore reads the header and verifies the token itself. The AWS account, connected through **Connect an AWS role**, accepts the token in an exchange and hands back an AWS credential.